**Message streaming, fine-grained tool streaming and refusals**

Message streaming delivers a Claude Messages API response incrementally, as server-sent events, during generation. Fine-grained tool streaming extends this to a tool's input, which reaches the client as Claude writes it, without the server first buffering and checking the JSON. On models later than Claude 5.5, a strict tool's input (one held to the tool's JSON Schema) can arrive in larger parts or all at once. Streaming refusals end a streamed response with `stop_reason` `"refusal"` when streaming classifiers stop it for a possible policy violation.